**I assumed the skill in oasis-b's RPG Maker Helper plugin was only for bug reports. Can't it do more than that?**

It can. Finding bugs is only one of the situations that the `rpg-maker-helper` skill is meant for. The skill, part of the RPG Maker Helper plugin by oasis-b in the Claude marketplace, is for use when a user works on an RPG Maker MV or MZ game. It also applies when the user asks how something in their project works, or asks why an event, door, quest or switch does not do what they expect. A question about how an existing quest is set up fits it as well as a request for bugs does.